Building a school timetable means running a solver for many minutes, and principals using one scheduling assistant can't ask follow-up questions in the meantime. The product runs on Amazon Bedrock, and its developer needs to know which models could fix this.

The fix is async tools on the Messages API. His application replies to the solver call right away with a `tool_result` block whose `status` is `"running"`, declares the wait tool in `tools`, and sends the timetable when it's ready. Amazon Bedrock supports this for 10 models:

- Claude Fable 5.1 and 5
- Claude Mythos 5.1 and 5
- Claude Opus 5.5, 5 and 4.8
- Claude Sonnet 5.5 and 5
- Claude Haiku 5.5

This list belongs to Amazon Bedrock alone. Amazon Bedrock (bedrock-runtime) is a separate platform entry with a different set of models and its own limits.